**Controlling how deeply Claude Opus 5 reasons**

To make Claude Opus 5 reason more or less before it responds, a developer changes one value in the API request. It is easy to put this value in the wrong spot, because it does not sit beside the `thinking` block that configures adaptive thinking. The correct location is the `output_config` object, and the parameter is named `effort`. This Python SDK example assumes `client = anthropic.Anthropic()`:

```python
response = client.messages.create(
    model="claude-opus-5",
    max_tokens=16000,
    output_config={"effort": "high"},
    messages=[{"role": "user", "content": "Help me debug this function."}],
)
```